**Am I right that Cox Communications sees its prospect-to-order agent as a pattern for other departments, beyond B2B marketing?**

That is the intention, on the condition that the pattern is proven first. Eric Pace, Head of AI at Cox Communications, discussed the prospect-to-order agentic function, which Cox was building for B2B marketing to go full lifecycle against an entire segment, in a Q&A with Anthropic published June 25, 2026. He said, "We want the next three months to show us what the next three years could look like." Once Cox proved the pattern, Pace said, it would have a template that it could take to any department in the company.